People who read Claude Fable 5.2's report after long agentic work typically missed the files and tool calls behind it, so the report must stand alone. A system prompt can ask for main points up front, ordinary words, no labels coined during the task, paragraphs where ideas connect, and bullets only for separate items. Anthropic's suggested text for this is headed "Communicating clearly" and includes this sentence:

```text
Write mostly in the style of ASD-STE100 Simplified Technical English: short sentences, one idea per sentence, active voice, and consistently using the same word for the same thing.
```